**`messages_after_compaction` and its async tool exceptions**

`messages_after_compaction`, in Anthropic's Python example for threshold compaction (Claude API, beta), is an assistant message holding the summary block followed by three preserved messages: the previous exchange and the current user message.

```python
messages_after_compaction = [
    {"role": "assistant", "content": [compaction_block]}
] + preserved_messages
```

With async tools, where a call can still be running when compaction happens, this list must not replace the history in two cases. One is a tool call still running at the block. The other is a preserved message containing a `tool_result` for a call made earlier than those messages. The code then keeps the original list, appends the response and continues.